**Q: Forking a Claude Agent SDK session gives me a sandboxed copy of my project, right? So the forked agent can rewrite files and my original session won't see any of it?**

That's a mistaken assumption. A fork branches the conversation history, not the filesystem. The new session begins with a copy of the original's prompts, tool calls, tool results and responses, but your files are not copied with it.

If the forked agent edits a file, the edit is real, and any session working in the same directory can see it, including the original session when you resume it. What stays unchanged is the original's session ID and conversation history.

When you need to branch and revert file changes, use file checkpointing, the feature that snapshots and reverts file changes the agent made within a session.